`client.Beta.Vaults.Archive` archives a vault in Claude Managed Agents, where a vault is the store of credentials for MCP servers. The Anthropic Go SDK method takes three arguments: a context, the vault ID as a positional argument, and an `anthropic.BetaVaultArchiveParams` value, which can be passed empty. It returns a result and an error, and the example discards the result.

```go
_, err = client.Beta.Vaults.Archive(ctx, vault.ID, anthropic.BetaVaultArchiveParams{})
if err != nil {
    panic(err)
}
```